Screenwriters upload scripts to a feedback service, which must know precisely how large each script is from Claude's point of view. The developer's measuring step still names the earlier Claude model from the prototype, while the live service sends scripts to a Claude 4.7 model. The two sets of numbers never agree.

Claude processes text as tokens, units that can be words, subwords, characters, or bytes. Token counting is the Claude Platform feature that gives exact counts, and it has to be used with the model that the application will call. The model matters because characters per token vary by model and by language. Claude 4.7 and later models and Claude Mythos Preview have a newer tokenizer that yields approximately 30 percent more tokens for the same text than earlier models. Pointing token counting at the live service's Claude 4.7 model fixes the measurement.